**Q: How does tax-season-organizer track which contractors still owe me a W-9?**

A: In two places within its 1099 prep package. The 1099-NEC candidates table has five columns: payee name, total paid, data sources, W-9 status, and notes. W-9 status takes one of three values: on file, missing, or unknown. After that table comes a separate, numbered missing W-9 action list. It names the contractors who need to provide a W-9 form before filing, shows the amounts paid to them, and includes a reminder to request the form. The skill is part of Anthropic's Small Business plugin, and it prepares the package for your accountant's review.